Migrating to `claude-sonnet-4-5-20250929`, the model ID of Claude Sonnet 4.5, was Anthropic's recommendation for users of two older models facing retirement on October 28, 2025. The stated benefit was improved performance and capabilities. Those older models were `claude-3-5-sonnet-20241022` and `claude-3-5-sonnet-20240620`, together known as Claude Sonnet 3.5, and their deprecation notice was dated August 13, 2025.